Some Google Cloud organizations use an organization policy to limit the token issuers that their workload identity pools are permitted to trust. An admin connecting Claude Tag to Google Cloud in such an organization has one extra step to finish ahead of the rest of the setup: getting the issuer of Claude's identity tokens allowed. The value to allow is `https://identity.anthropic.com/agents`. This step applies only when that kind of restriction exists.